**What hardening does the screen need where people allow Claude to access their account through our connector?**

One risk is a browser tricked into the wrong account, for example by an emailed sign-in link. For the beta sign-up with Claude flow, protect this permission screen in three ways:

- Build the allow button as a `POST` form under your cross-site request forgery (CSRF) protection, using a token tied to the session.
- Include the displayed account's ID in the form, and proceed only when it matches the account logged in to that browser's session. On a mismatch, show your login page or redisplay the screen for the logged-in account.
- Block other sites from showing the screen in a frame.